A team lead remembers a puzzling afternoon some time ago. A colleague rolled back Claude Code's edits to an earlier checkpoint, saw no complaint, and later discovered that one file still held the unwanted changes. She wonders whether that can happen again.

The behavior matches how `/rewind`, Claude Code's command for restoring code to a checkpoint, worked before v2.1.260. In those versions, Claude Code silently skipped files whose backups were missing, and the rewind appeared to succeed. From v2.1.260, a restore that fails on at least one file and restores none reports an error:

```text
Failed to restore the code:
No files were restored: 1 file failed (backup missing, or the file could not be updated)
```

Anyone on her team still running a version older than v2.1.260 can't take a quiet rewind as proof that every file came back.